# Questions and Answers: Claude for Financial Advisors and Serving More Households

**Why did Anthropic link Claude for Financial Advisors to unmet demand for advice?**
When announcing the suite, Anthropic pointed to EBRI's 2026 Retirement Confidence Survey. In that survey, over four in 10 American workers said they don't know who to go to for good financial or retirement planning advice. Anthropic's argument was that time saved on prep and paperwork can go either to a current client or to a new household the advisor doesn't yet have capacity to serve.

**What does the suite consist of?**
It has two parts. Connectors let Claude access the custodians, asset managers and wealth technology providers that advisors depend on most, so a client's information can be handled in one place. Skills apply that information to particular tasks, such as meeting prep, portfolio analysis and compliance checks, always in service of the advisor's own judgment and style.

**Is there a connector for prospecting?**
Yes. FINNY, a growth and prospecting platform, connects Claude to an advisor's campaign results, broken out by channel and sequence step. Advisors can also enrich prospect lists from their CRM (customer relationship management system) or upload new lists directly in Claude.

**Which connector handles rates and invitations?**
Flourish does. It connects Claude to advisors' books of business, where they can check rates, manage invitations, work with client information and get ready for client meetings.

**What supports opportunity analysis among existing households?**
Orion's connector lists opportunity analysis among its uses, along with household reviews, meeting prep and follow-up. It draws on Orion portfolio reporting and Redtail CRM insights.